**Rolling out a `passthrough` user profile ID to live conversations**

A `passthrough` user profile ID attributes Claude API requests to an end customer, such as a company that buys API access from you. The first time you send it, that customer's conversations already in progress switch from no ID to a `passthrough` ID. As a result, the API can drop their earlier thinking blocks, token counts can leave those blocks out, and requests to continue a message thread return `404`. These effects are expected during rollout, and you should send the ID anyway.